# Questions and Answers: What the `ant apply` Lockfile Controls

`ant apply` in the `ant` CLI (version 1.30.0 or later) writes `claude-lock.json`, a lockfile recording the Claude API resources created from your files and the organization and workspace that hold them.

**Why would valid credentials be refused?**
They have to resolve to the organization and workspace in the lockfile, and any others are rejected. For CI, authenticate with Workload Identity Federation instead of a stored API key, using an identity that reaches that same pair.

**How do I work with two workspaces?**
Maintain one lockfile for each and pick it with `--lock-file <path>`, which replaces the upward search from the current directory. A lockfile that mismatches your credentials' organization or workspace is refused.

**Why didn't my GitHub-hosted skill change after new commits?**
A skill referenced by GitHub URL is pinned to the commit saved in the lockfile. Run with `--upgrade` to re-resolve it.

**How do I remove a resource whose file is gone?**
Use `--prune`, which removes whatever the lockfile lists that no file declares anymore. `--force` does a different job: it applies despite a resource having been changed, archived or deleted outside the files.

**Can I preview without touching the lockfile?**
Yes. `ant apply --dry-run .` prints the plan and exits, applying nothing and leaving the lockfile unwritten, which suits pull requests.

**Will that preview fail the check when the plan is blocked?**
No. A dry run returns exit code 0 even for a blocked plan, so reviewers need to read its output.